Summer interns at a bike-sharing company are prototyping a repair-ticket summarizer on the Claude API. Their mentor gave them a separate workspace, a division of the organization's API usage, and wants a ceiling on what it can cost in a month.

A workspace spend limit caps a workspace's monthly spending. The mentor sets it in the Claude Console:

1. Go to Spend limits at `platform.claude.com/spending/spend-limits`.
2. Under **Workspace limits**, choose the interns' workspace from the dropdown menu.
3. Click **Set limit** or **Adjust limit** next to **Monthly spend limit**.

The cap can keep the interns below the organization's limit but can't raise that limit. One platform exception matters: spend limits are not available for the default workspace on Claude Models on Google Cloud (Anthropic managed) or on Claude Platform on AWS.